**Working past 18 hours in Remote Control without a presence check**

With Trusted Devices turned on, a Claude Code Remote Control user whose sign-in is older than 18 hours usually has to sign in again or confirm presence with Face ID, Touch ID, Windows Hello, or a passkey. There is an exception. If the browser holds a key on the computer, keeps proving it has that key, and claude.ai accepts it, work can continue beyond the 18-hour mark with no such confirmation. Possession of the key says nothing about which person is at the keyboard. This exception is the device-bound sign-in, built on Device Bound Session Credentials (DBSC).